# Reading the Diagnosis When the Pattern Word Says Little

A Claude API request that replays `thinking` blocks is checked against each block's `signature`, which records the earlier conversation and the previous thinking block. This is preserved thinking. When verification fails, the diagnosis header offers a `kind` and a `pattern`. Usually the pattern names the cause, but three cases need closer reading.

**`pattern=not_applicable`.** The full header reads `kind=predecessor_missing; pattern=not_applicable`, and the information is in the kind. `predecessor_missing` and `predecessor_reordered` belong to the chain check: the surrounding prefix is intact, but a thinking block was taken out of the middle or the blocks changed order. Suppose the original held blocks A, B, C and D. Replaying B, C, D or A, B, C keeps a contiguous window. Replaying A, C, D does not. If a strip cannot be avoided, make it deterministic and record it so that it replays the same way each time.

**`unknown` with `blocks_removed` or `blocks_replaced`.** The history got shorter in a way the API has no more specific name for, or several edits landed in one request. Compare the two requests to see which messages were removed or replaced, then apply the remedies for truncation or compaction. Those include server-side compaction or context editing, and simple compaction, which sends a summary plus the new turn and nothing older.

**`foreign_prefix` with kind `unrelated`.** The block came from a different conversation altogether, so a diff of the request pair has nothing to show. Examine session keys and stores that multiplex several conversations, and correct the keying. This label appears on long conversations. A short conversation with the same bug reports an ordinary `multiple` / `system_and_tools_changed`, which can misdirect attention toward the system prompt and the tools.